**Putting the pyramid in a board deck**

A slide deck for a board or campaign committee can include the tiered fundraising visual that Claude produced during a conversation in the Claude app. To get it there, the user hovers over the inline gift pyramid, which lays out the gifts a campaign goal requires at each level. The options that appear on hover let the user copy the pyramid as an image.